**Briefing: the example workbook in the comps-analysis skill**

**What the skill is.** The market-researcher agent plugin in Anthropic's GitHub repository anthropics/financial-services includes comps-analysis, a skill that teaches Claude to produce institutional-grade comparable company analyses. Such an analysis compares peer companies in a structured Excel or spreadsheet file that brings together operating metrics, valuation multiples and statistical benchmarking.

**The reference file.** The skill points to an example analysis at `examples/comps_example.xlsx` and sets rules for that file and for other example files in the skill's directory.

**What examples are for.** Claude is told to draw three things from them: the structural hierarchy, meaning how sections flow; the level of rigor expected, covering statistical depth and documentation standards; and principles such as clear headers, transparent formulas and audit trails.

**What examples are not for.** The skill rules out exact reproduction of an example's format or metrics. It also tells Claude not to copy a layout without considering context, and not to apply one visual style regardless of the audience.

**What shapes the analysis instead.** Four kinds of specifics are listed:
- Industry context matters, since big tech mega-caps need different metrics than emerging SaaS startups.
- Sector-specific metrics should be added early. For tech, the skill's examples are cloud ARR, enterprise customers and developer ecosystem.
- Company familiarity changes the balance, as well-known companies may need less background and more focus on delta analysis.
- Decision type changes the emphasis, with M&A requiring a different one than ongoing portfolio monitoring.